Anthropic's Python SDK migration guide, `MIGRATION.md`, is the authoritative change list for moving the package from a 0.x release to 1.x. It sits on the `main` branch of the SDK's GitHub repository at `https://github.com/anthropics/anthropic-sdk-python/blob/main/MIGRATION.md`. Every breaking change between the two major versions has an entry there, and each entry pairs the code as written before the change with the code as written after it. A developer can compare existing Claude API calls against those pairs to see which ones need editing.